**Preparing a private CA file for a runner**

Before pointing `GIT_SSL_CAINFO` at a certificate file on a Claude Code self-hosted runner that uses Anthropic-managed git, check three things about it: the size is 1 MiB or less, the contents are PEM `CERTIFICATE` blocks, and the runner's user has read access. Confirm too that the host has a system CA bundle, either `/etc/pki/tls/certs/ca-bundle.crt` or `/etc/ssl/certs/ca-certificates.crt`. From these two inputs, a runner on v2.1.283 or later builds the per-session certificate file. This applies to self-hosted environments, which Team and Enterprise plans have in public beta.